**Code review: the end of `run_team`**

Under review is the closing part of `run_team`, the Python function that runs a lead-and-helpers team over the Messages API in the Claude Cookbook notebook "Multi-agent teams under latency pressure and budgets" (September 18, 2026, default model `claude-fable-5-1`).

```python
progress = asyncio.create_task(report_progress())
try:
    answer = await run_agent(
        hub,
        clock,
        "lead",
        system=LEAD_SYSTEM,
        task=question + time_matters,
        tools=[*TASK_TOOLS, CREATE_SUBAGENTS, SEND_MESSAGE, WAIT_FOR_MESSAGE],
        dispatch={**task_handlers, "create_subagents": create_subagents},
        show_clock=show_clock,
    )
finally:
    for t in [progress, *helpers.values()]:
        t.cancel()
    await asyncio.gather(progress, *helpers.values(), return_exceptions=True)
```

**The lead's call.** No `max_turns` is passed, so the lead gets the default of 40 turns from `run_agent`, the agent loop. Helpers are launched elsewhere with `max_turns=15` and `report_to="lead"`. `CREATE_SUBAGENTS` appears only in the lead's list; helpers have `TASK_TOOLS` (the tools you supply), `SEND_MESSAGE` and `WAIT_FOR_MESSAGE`.

**The progress task.** `report_progress` runs beside the lead. Every `PROGRESS_EVERY` seconds it prints the elapsed seconds, the number of agents whose status is "active" or "waiting", and the total task-tool calls so far. Its loop condition is `while PROGRESS_EVERY:`, so `None` or `0` disables the output.

**The cleanup.** Putting cancellation in `finally` covers both exits, a finished answer and a failed lead. Helpers still running at that point are no longer needed, so they are cancelled along with the progress task and then awaited with `return_exceptions=True`.

**The return value.** After cleanup, callers get a dict with seven keys: `answer`, `seconds` (rounded wall-clock elapsed time), `helpers` (how many were spawned), `budget`, `tool_calls` (the total), `usage` (tool-call counts per agent) and `log` (the full log of the run).